# How to Fetch a Long Document with Dynamic Filtering (Messages API, Python)

This how-to adds the web fetch tool to a Claude Messages API request so that Claude can read a research paper at a URL without loading all of it into context.

**Step 1: Pick a version with dynamic filtering.** Dynamic filtering means that Claude writes and runs code to sift fetched content before it enters the context window. Relevant information is kept and the rest is discarded, which lowers token consumption while maintaining response quality. The latest tool version, `web_fetch_20260318`, supports it.

**Step 2: Pick a compatible model.** Dynamic filtering works with Claude 4.6 and later models and with Claude Mythos Preview. The example uses `claude-opus-5-6`.

**Step 3: Put the URL in the user message.** Claude can fetch only URLs that have already appeared in the conversation, and a user message is one of the accepted places.

**Step 4: Declare the tool in `tools`.** In the Messages API, this entry is what enables web fetch.

```python
import anthropic

client = anthropic.Anthropic()

response = client.messages.create(
    model="claude-opus-5-6",
    max_tokens=4096,
    messages=[
        {
            "role": "user",
            "content": "Fetch the content at https://example.com/research-paper and extract the key findings.",
        }
    ],
    tools=[{"type": "web_fetch_20260318", "name": "web_fetch"}],
)
print(response)
```

**Step 5: Read the response.** No fetch handler is needed in the Python code. Web fetch is a server tool, so the API retrieves the page during the request and inserts the result into the conversation itself. There is no `tool_result` to return for the fetch.

The code execution tool that dynamic filtering runs on is enabled automatically for the request and does not need its own entry in `tools`.